**Design note: feeding a status board from an hourly agent**

The system described here is a status board that shows the latest summary produced by a Claude Managed Agents scheduled deployment (beta, `managed-agents-2026-04-01`). The deployment starts one agent session per hour, and the board has to know when fresh output exists.

*Rejected: refresh at two minutes past the hour.* This idea treated `schedule.upcoming_runs_at` as a promise. Those timestamps restate the configured schedule exactly, but the platform adds jitter to distribute load. The jitter goes up to 15% of the gap between runs, is floored at 5 seconds and is capped at 9 minutes. Fifteen percent of an hour is 9 minutes, so a refresh at :02 could happen before the session has even been created.

*Adopted: follow the run.* Each trigger attempt leaves a deployment run record, whose ID starts with `drun_`, whether or not a session resulted. When the attempt succeeds, the record holds a `session_id`. The board's backend takes that ID and tracks the session the ordinary way, through the event stream or webhooks, and refreshes from what the session reports. When the attempt fails, the record holds an `error` whose `type` says why session creation was rejected, and the board marks that hour as stale.

*Timezone.* The board expects exactly one entry per hour. An hourly schedule necessarily crosses the 1-3 AM local window, where daylight saving changes drop times that do not exist and fire repeated times twice. Avoiding the window is impossible for this job, so the schedule runs in UTC.